**Entra error `AADSTS7000218`**

`AADSTS7000218` is the Microsoft Entra error that a member sees at sign-in to the Microsoft 365 connector in Claude Desktop (Claude for Government) when **Allow public client flows** is set to **No**. The setting belongs to the application that the agency registered in Microsoft Entra ID for the connector. Someone with administrator access to that app registration changes **Allow public client flows** to **Yes**, which fixes the error.